**Anatomy of a message exchange in Go**

Every basic call to the Claude API from Go has an outbound half, the parameters, and an inbound half, the content blocks. Both have shapes worth learning separately.

Going out, the request is a struct of type `anthropic.MessageNewParams`. Its `Model` field names the model. Since `anthropic.Model` aliases `string`, a literal such as `"claude-opus-5-6"` (Claude Opus 5.6) fits without conversion, and string ids are accepted for all models by all SDK versions. `MaxTokens` is set to a number, 16000 in the code below. `Messages` is a slice of `anthropic.MessageParam`; a user turn is built by wrapping `anthropic.NewTextBlock(...)` in `anthropic.NewUserMessage(...)`.

```go
func ask(ctx context.Context, question string) error {
    client := anthropic.NewClient()

    response, err := client.Messages.New(ctx, anthropic.MessageNewParams{
        Model:     "claude-opus-5-6",
        MaxTokens: 16000,
        Messages: []anthropic.MessageParam{
            anthropic.NewUserMessage(anthropic.NewTextBlock(question)),
        },
    })
    if err != nil {
        return err
    }

    for _, block := range response.Content {
        switch variant := block.AsAny().(type) {
        case anthropic.TextBlock:
            fmt.Println(variant.Text)
        }
    }
    return nil
}
```

Coming back, `client.Messages.New` yields two values in the usual Go style, and the error is examined first. The reply is not one string. `response.Content` is a list of blocks, and each block can be of a different kind. Calling `block.AsAny()` exposes the concrete variant, which a type switch then sorts. In the `anthropic.TextBlock` branch, `variant` has a `Text` field holding the words of the answer. Blocks of any other kind, such as an `anthropic.ThinkingBlock` carrying reasoning, match no case in this switch and are passed over.